**Testing that an app survives redacted responses**

An application built on extended thinking in the Claude API should keep running when Claude's reasoning arrives encrypted instead of readable, in what is called a redacted thinking block. Such blocks show up only sometimes, after internal safety systems flag the thinking. A developer who wants to check for graceful, crash-free handling doesn't need to wait for one: Claude can be forced to return a redacted block during testing by sending it a special trigger string.